A paralegal at a game studio is handed a freelance animator's contract and asked whether the studio will really own the finished characters. He would like a short checklist to work from.

Anthropic's claude-for-legal repository has one in the `ip-clause-review` skill of its `ip-legal` plugin. The skill's assignment gap check looks at five things: whether the assignment is in the present tense, how wide its scope is, whether moral rights are waived, whether there is a further assurances clause (a promise to sign whatever else is needed to perfect the assignment later), and what the pre-existing IP carveout excludes.

When any of the five is missing or weak, the skill instructs Claude to flag it at the top of the memo with a 🔴 (Critical) or 🟠 (High) severity and a specific redline, so it is not buried among other line items. A lawyer then reviews the draft and decides.